**Q: I'm a first-year analyst and my team wants to try the teaser skill from Anthropic's Investment Banking plugin. What should I pull together beforehand?**

The first step of the teaser skill, found in the anthropics/financial-services repository, is gathering seven inputs for the anonymous one-page teaser. It needs a company description covering what the business does and how it makes money, plus the sector or industry. The key financial metrics are revenue, EBITDA (earnings before interest, taxes, depreciation and amortization), growth rate and margins. It also collects the geographic footprint and 3-5 key selling points. Two inputs are decisions rather than data: what to anonymize versus disclose, and the target buyer audience, which can be strategic buyers, financial buyers, or both.